Ahmed, an executive assistant in a hospital system's legal department, has been asked to pull up last Monday's drafts to outside firms and find out why one case was left out.

The oc-status skill in the litigation-legal plugin, part of Anthropic's GitHub repository anthropics/claude-for-legal, drafts those status-request emails and saves each run in a folder named for its date. Every draft is its own file, one email per file, named by the matter's slug (its identifier):

```
~/.claude/plugins/config/claude-for-legal/litigation-legal/oc-status/[YYYY-MM-DD]/[slug].md
```

The same dated folder holds a run summary:

```
~/.claude/plugins/config/claude-for-legal/litigation-legal/oc-status/[YYYY-MM-DD]/_summary.md
```

That `_summary.md` records what ran, what was skipped and why. Ahmed opens Monday's folder for the drafts, then reads the summary for the reason the missing case was skipped.